Listing Artifacts, downloading one version, downloading the current content and deleting an Artifact are four separate jobs, and Anthropic's Compliance API gives each its own endpoint. In that order, the endpoints are named List Code Artifacts, Download Code Artifact Version Content, Download Code Artifact Content and Delete Code Artifact. Together they make up the Compliance API's Artifacts section, and their routes share one base path:

```
GET    /v1/compliance/apps/code/artifacts
GET    /v1/compliance/apps/code/artifacts/{artifact_id}/versions/{version_id}
GET    /v1/compliance/apps/code/artifacts/{artifact_id}/content
DELETE /v1/compliance/apps/code/artifacts/{artifact_id}
```